**Reply to a product manager's two feature requests**

Hi Dana,

You asked for two additions to our research assistant, which runs as a Claude Managed Agents agent on Claude Opus 4.5: a "thinking depth" slider tied to the thinking budget, and a side panel that shows Claude's reasoning live. Neither can be built as written.

First, some background on the model. Managed Agents normally runs agents with adaptive thinking, in which Claude determines whether and how much to think. Claude 4.5 models are treated differently. For them, Managed Agents uses extended thinking, in which Claude thinks against a token budget. Our Claude Opus 4.5 agent falls under that exception.

A budget sounds like the ideal thing to attach to a slider, and on the Messages API extended thinking (now deprecated) does take a required `budget_tokens` value from the developer. In Managed Agents, however, the platform fixes the amount. We can't turn it up for hard questions or down for easy ones, so the slider would control nothing.

The side panel runs into a separate limit. Our app does receive an `agent.thinking` event from the session, which is probably why the panel seemed feasible. That event tells us the agent is making progress, but it contains no thinking text, so the panel would have nothing to print from it.

What I can offer instead is a status line, such as "Working through your question", driven by `agent.thinking`. It lets users see that the session is active, and it relies on the event only as a progress signal. I suggest closing the slider ticket and rewriting the panel ticket around the status line.